Scrolling through request logs from a hiking-route recommender, a developer groups her Claude calls by URL path. She knows that conversation transcripts are kept until deleted, and she supposes that the data handling terms concern only the path that carries conversations.

Her recommender is built on Claude Managed Agents (beta), whose data handling status covers three endpoints:

- `/v1/agents`
- `/v1/sessions`
- `/v1/environments`

One status holds across all three. They are not eligible for HIPAA. They are also not eligible for zero data retention (ZDR), apart from self-hosted Managed Agents under Legacy ZDR. A call to `/v1/agents` that updates the agent (the saved, versioned bundle of model, system prompt and tools) therefore falls under the same terms as traffic to `/v1/sessions`, so she can label the three groups in her log view identically.